A florist's web developer has a one-file Python script offering a test tool, and she wants it running beside the containers that connect Claude to her private network. Writing a Dockerfile for a quick experiment feels excessive.

The local Docker Compose quickstart for MCP tunnels on Claude Platform (research preview) skips the custom image. Its sample MCP server, the program exposing tools to Claude, runs on a stock Python image with this entry under `services`:

```yaml
  hello-mcp:
    image: python:3.13-slim
    working_dir: /app
    volumes:
      - ./hello_server.py:/app/hello_server.py:ro
    command: sh -c "pip install --quiet mcp && python hello_server.py"
    restart: unless-stopped
```

The script `hello_server.py` is mounted read-only into `/app`, the working directory. The command installs the `mcp` package and then launches the script. All three services in the compose file, `mcp-proxy`, `cloudflared` and `hello-mcp`, use `restart: unless-stopped`.